**I handle the budget and not much else. How does making decks and designs in Claude show up in what we pay?**

That depends on your plan type. On Claude Team plans and seat-based Enterprise plans, artifact usage (designs, decks, docs, and so on) draws from each user's seat usage limits, including session and weekly limits. Admins can purchase usage credits for users who need more than that. On usage-based Enterprise plans, artifact usage bills from your organization's consumption at standard API rates, and your organization, group, and per-user spend limits apply to it. Neither arrangement has a separate artifact allowance.